The right moment to respond to a tool call in a Claude Managed Agents (beta) multiagent session can be the event for that call itself. A client loop that collects pending calls and answers them only after seeing an idle event does not follow this rule. Responding call by call, at each call's event, is the required handling when the session uses async tools.